Project and project tag reporting is a beta feature of Claude Platform's Usage and Cost Analytics API, and its beta header is `analytics-usage-cost-2026-08-24`. The feature supplies parameters that group a report by project or by project tag and that filter a report to chosen projects or tag values. A project tag is a key with a value, such as `cost_code` and `CC-4410`. The usage endpoint takes these parameters, and the cost endpoint takes them too.